After an admin puts a gateway in front of Microsoft Foundry or Vertex AI, some users of the Claude add-ins for Excel, PowerPoint, Word and Outlook may still connect directly. Those are people who connected before the change, and they move to the gateway only by logging out (which deletes saved Claude for Outlook conversations and writing style) and signing in again. The gateway setting itself is typed into the generated manifest URL by hand or supplied per user by a bootstrap endpoint, until the setup wizard accepts it. The keys are `azure_base_url` for Foundry and `gcp_base_url` for Vertex AI.